The low-effort run of a newer Claude model has clearly missed the quality floor on the eval for a code-review bot. Its developer is tempted to try every cheaper model at low effort, then every higher effort setting in turn.

An eval-driven cost search over the grid of model tiers and effort levels handles a fail more narrowly. After a fail at tier k and effort e, presume that every lower tier also fails at effort e. This is the tier-monotonicity assumption. The next move is right, to higher effort on the same tier.

Two limits apply once there is an incumbent, meaning a cell that already passed at cost c*. Step right only into cells projected to cost less than c*, and cap the rightward walk at one or two notches. Quality is too weakly monotone in effort to chase further.